**When the tool count becomes an accuracy problem**

A team that merges several integrations into one Claude API agent can end up with, say, 80 tools loaded at once. That is well over the 30–50 mark, after which Claude gets less reliable at selecting the correct tool. Shrinking the library is not the only remedy. Narrowing what the model sees on each request to a small, relevant group keeps its choices accurate across thousands of tools. On Claude 4.5 and later models, the tool search tool does this narrowing by loading definitions on demand.